`helm rollback` doesn't undo issuing a server certificate from a new certificate authority (CA) that you supplied to a Claude Enterprise MCP tunnel. On Helm, the **Issue a server certificate from the new CA** step puts the new certificate in service. Returning to the old CA, while it's active and has more than 90 days left, starts with setting `certificates.caSecret` to the old Secret's name and running setup again.